**Q: I registered a telemetry destination with a full URL, path and all, but the compliance log shows only `https://collector.example.com`. Did my path get dropped from the configuration?**

The short value comes from how the activity is recorded. In the Claude Compliance API feed (`GET /v1/compliance/activities`), `platform_telemetry_destination_created` records that a telemetry destination was registered for the organization, and its `endpoint_url` field holds only the scheme, host and port of the endpoint URL, with no path:

```json
{
  "type": "platform_telemetry_destination_created",
  "endpoint_url": "https://collector.example.com"
}
```

There is one exception: older events can carry the whole URL as stored, so code that reads historical activities should accept both forms. The field is also optional and can be `null`.